**Q: Do I really have to re-explain our Slack channels and severity levels to Claude Cowork every time a rotation ends?**

No. Create a Claude Cowork project from your on-call folder, meaning the working folder that holds files such as your handoff template, last week's brief and the runbook index. With the project in place, three things stay attached for every rotation: the handoff template, the channel list and the severity definitions. When the next shift ends and you ask Cowork for the on-call handoff brief, that context is already there, so you don't supply it again from scratch.